The publish time of the version inside a Compliance API Artifact ZIP is recorded as an RFC 3339 UTC timestamp in `created_at`, which is null if the time isn't known. The version's title is in `title`, with its ID substituted when no title is kept, while `version_id` is null. The requested ID is echoed in `artifact_id`, and included and excluded files are listed in `files` and `omitted_files`. All six fields belong to `files.json`, the index in a ZIP archive of a version's files.